The `application_type` parameter is mandatory for Model Context Protocol (MCP) clients that use Dynamic Client Registration, which is deprecated as of protocol version `2026-07-28` but still available. Clients MUST specify an appropriate value. If the parameter is omitted, it defaults to `"web"` under OpenID Connect (OIDC), and that default can conflict with native-style redirect URIs. Authorization servers that do not implement OIDC safely ignore the parameter.